A reference librarian receives a dozen links a day from patrons and currently opens each one, copies the text, and writes a few lines by hand. She knows a little Python and wants a script that takes a URL and returns a short overview.

The Claude Cookbook recipe "Summarizing web page content with Claude Haiku", published on March 13, 2024, fits this job. It works in three steps, using Python and the Claude API:

1. Her own code downloads the page from its URL, using the `requests` library.
2. The page content goes into a prompt that asks for a summary.
3. The prompt is sent to Claude Haiku (`claude-haiku-5-5`) with `client.messages.create`, and the summary is read from the response.

Her script does the fetching, so Claude receives the page content itself inside the message. The recipe's worked example summarizes the Wikipedia article on the 96th Academy Awards.